**Token providers and caching in Okta federation**

A token provider is the function that gives an Anthropic SDK an Okta JWT for Workload Identity Federation to the Claude API; in Python it is passed as `identity_token_provider`. Where an SDK's option takes a provider, the SDK invokes it each time the Anthropic access token approaches expiry. The provider should answer every call with a fresh Okta token. Storing a single token and returning it indefinitely is the pitfall to avoid.